Marisol runs a small advisory practice and already keeps her clients' portfolios in BlackRock's tools for advisors. She would like to work with those portfolios from inside a conversation with Claude and wonders whether something ready-made exists for that.

The Claude marketplace lists a plugin named BlackRock Advisor Center. It supplies BlackRock Advisor Center 360° skills covering AC360 capability routing, guided benchmark selection, guided portfolio building, portfolio observations and opportunities, wealth projections, portfolio review, and capital gains and tax analysis. These skills do their work through Advisor Center MCP tools. Marisol can get the plugin from its marketplace page, which has an "Add to Claude" button that opens in a new tab.